A craft brewery runs a batch-planning agent on one Docker machine, and the disk is nearly full. The head brewer's nephew, who handles IT, finds a forum post that promises to reclaim space with a single cleanup command.

That command is dangerous on a Docker Compose deployment of self-hosted Claude Managed Agents. Each session stores the agent's files in its own volume, and the session's sandbox stops whenever the session is idle. Running `docker volume prune --all` on the Docker host deletes the files of live sessions that are between turns, so a half-finished fermentation schedule would disappear. It must never be run there.

The way to learn where the space went is this command, which shows the size of each volume:

```bash
docker system df -v
```

With those sizes he can see which volumes have grown the most.